The operations manager of a food bank has a dozen access sets for Claude in Slack, and new volunteers can't tell what each is for. She has been squeezing explanations into the names, which have grown unreadable.

Each set is a Claude Tag Bundle, and a Bundle has a separate field for its purpose. In the Claude API's beta Claude Tag organization API, Update Bundle (`POST /v1/organizations/claude_tag/bundles/{bundle_id}`) accepts `description`, an optional string or null that says what the Bundle is for.

```json
{
  "description": "Access for the weekend delivery coordinators."
}
```

The limit is 2,000 bytes in UTF-8, which is counted in bytes and not characters. Leading and trailing white space is removed. Sending null or a blank value clears the description, so a string of only spaces erases it. Leaving the field out keeps the existing text.